For a per-model view of organization spend, add `model` to `group_by[]` on the Claude API's beta cost report. Each row's `group.model` then holds a name such as `claude-opus-5-5`, written the way the `models[]` filter expects it, so the value can be reused to narrow a later query. Not all cost belongs to a model: code execution and some flat fees can come back with a null model. Without the grouping, the field is null on every row.

```bash
curl -G https://api.anthropic.com/v1/organizations/analytics/cost \
    -H 'anthropic-version: 2026-10-21' \
    -H 'anthropic-beta: analytics-usage-cost-2026-08-24' \
    -H "Authorization: Bearer $ANTHROPIC_API_KEY" \
    -d 'starting_at=2026-09-01T00:00:00Z' \
    -d 'group_by[]=model'
```